**Which tools does the TestDino manual test case skill actually use? Just the names, please.**

The testdino-manual-tests skill in the TestDino plugin covers six TestDino tools. Three of them read data and three make edits.

For browsing:
- `list_manual_test_suites`
- `list_manual_test_cases`
- `get_manual_test_case`

For editing:
- `create_manual_test_case`
- `update_manual_test_case`
- `create_manual_test_suite`

All six concern manual QA test cases and the suites that contain them. Two of the browsing tools list suites and cases, and the third retrieves a single case. On the editing side, the skill can create a case, update a case, or create a suite.